**Greeting only on a fresh start**

Lucía's recipe-planning agent, built with the TypeScript Agent SDK, shows a welcome banner. She wants it on a new launch only, and she wants a short note when someone returns to an earlier conversation. She currently tracks this with a flag file on disk.

The `SessionStart` hook event already carries the distinction. Its `SessionStartHookInput` has a `source` of `"startup"`, `"resume"`, `"clear"`, `"compact"` or `"fork"`. The optional fields are `agent_type`, `model`, `session_title`, `seconds_since_last_response`, `context_tokens`, `prompt_cache_likely_expired` and `estimated_cache_write_usd`.

```typescript
function banner(input: HookInput) {
  if (input.hook_event_name !== "SessionStart") return;
  if (input.source === "startup") console.log("Welcome!");
  if (input.source === "resume") {
    console.log(`Back to ${input.session_title ?? input.session_id}`);
  }
}
```

Any of those seven optional fields can be missing. Lucía therefore falls back to `session_id`, a required field of `BaseHookInput`, the base type that every hook input extends.